A data engineer at an insurance firm registered the wrong cloud bucket with the firm's Claude organization and wants it gone right away. Whether that works depends on the state the bucket's record is in.

Such a registered bucket is External Storage in the Claude API, and the call is Delete External Storage:

```
DELETE /v1/organizations/external_storage/{external_storage_id}
```

Storage is deleted at once if it is pending configuration, available, or active but never attached. There is one exception: immediate deletion does not apply when an Enterprise Frontier Safeguards workspace policy lists the storage. Any other storage gets a 400 response that says what to do next.

Her bucket was never activated, so it is still `pending_configuration` and goes at once, provided that no such policy lists it. If a 400 comes back, she reads it for the next step.